**`agent.thinking` in place of `agent.message`**

`agent.thinking` is a Claude Managed Agents (beta) event that carries no text. On some models, such as Claude Opus 5.5, it can arrive where a client expects an `agent.message` event: longer text that the agent writes between tool calls might not reach the client at all. Applications that display this between-call text as progress updates should prompt the agent to keep each update to a short sentence. Check this behavior before moving an agent to a new model.